### Step-by-step after a failed `order=desc` read?

**Q:** New to this API. Got `transcript_page_read_limit_exceeded` from the Claude Compliance API while reading a local session with `order=desc`. My guess is to keep my `page` token and cut `limit` in half. Right?

**A:** No on both counts. Lowering `limit` is not a reliable way around this error, and the recovery begins without any `page` token. Start a new walk (one pass through the session's pages) in oldest-first order:

```text
GET /v1/compliance/apps/sessions/local/{session_id}/messages?order=asc
```

Leaving `order` out works equally well. Before sending it, raise your client's request timeout to at least 5 minutes for this walk. Pass each response's `next_page` value as `page` on the following request, and finish when `next_page` is `null`. Should an oldest-first request hit the same error, don't retry it.